If you aren't an admin of your company's Linear workspace, the Claude Managed Agents Linear quickstart in anthropics/claude-quickstarts recommends a free personal workspace for testing, which its setup guide says takes two minutes and keeps an experimental agent out of production. Admin rights matter because only admins can create the app that the setup needs. The form demands a Developer URL, but any real `https://` address works, as it is merely a consent-screen link. The form sits under Administration → API, OAuth Applications, at `linear.app/<your-workspace>/settings/api`.